The saas-msa-review skill in Anthropic's commercial-legal plugin requires a source tag wherever a review cites a statute, regulation or case:

- `[Westlaw]`, `[statute / regulator site]` or the MCP tool name: retrieved from a legal research connector
- `[web search — verify]`: found by web search
- `[model knowledge — verify]`: recalled from training data
- `[user provided]`: taken from the counterparty draft or house files

Citations tagged `verify` carry higher fabrication risk and should be checked first. The skill says never to strip or collapse the tags.